**How do I find out where to report something involving Claude?**

*I'm a bit lost. I want to flag some content from Claude, my coworker thinks she found a vulnerability, and we can't tell whether those go under the same help article.*

They are separate articles, though both are in the Safeguards collection of the Claude Help Center. For your content issue, open "Report, block, and remove content from Claude", which covers all three of those actions. Your coworker should read "Public vulnerability reporting". The collection has a third article on requests of a different kind, "Law Enforcement Requests", which deals with requests from law enforcement. Choose by subject: content, a vulnerability, or a law enforcement request.